A traveler who compares the same two itineraries again and again, or spends more time on seat availability than on ticket prices, reveals what matters to them without typing a word. Such in-visit behavior is one of three context sources named by Puneet Mehta; the others are events in the world and the brand's existing knowledge of the customer. The signals are combined inside each brand's privacy and consent policies, and a genuinely ambiguous case can prompt a quick question right in the experience. Mehta was describing the approach of Netomi, which he founded and leads as CEO.